# The device's AWS profile in Claude Desktop SSH sessions

The AWS profile on the device keeps a role even when a Claude Desktop SSH remote session on Amazon Bedrock signs in with the host's profile. Session titles, tasks, and the connection test all still use the device's profile. The profile of the same name on the SSH host is the one that the Claude Code engine signs in with. Host-profile sign-in requires Claude Desktop 7.37095.0 or later and a host on Linux or macOS.